Code execution is provisioned automatically by the Claude API whenever dynamic filtering runs in a `_20260209` or later web search or web fetch tool. Dynamic filtering means applying filters to search results through that internal code execution, and both web tools use a single shared execution container for it. A request does not need its own `code_execution` tool for this. If it includes one anyway, the version must be `code_execution_20260120` or later, because older versions are rejected next to these web tools.